Priya maintains a tooling newsletter for her company's developers and wants to know how settled a new way of overseeing many coding sessions at once really is before she recommends it widely. The feature she has in mind is agent view, a single screen in the Claude Code CLI (the command-line interface for Claude Code) that lists the sessions a user has. Anthropic announced its availability in a changelog entry dated May 11, 2026. That entry carried the label Beta, and its text called agent view a research preview. For her write-up, Priya can state the date, May 11, 2026, the surface, which is the CLI, and the status Anthropic gave it, so readers know it was released as a preview.